A used-car marketplace wants Claude Opus 5.6 to consult its valuation function whenever a seller asks what a car is worth. The developer needs a way to get that call, and to notice when it doesn't happen.

Claude Opus 5.6 doesn't accept forced tool calls on the Claude API. On such models, leave `tool_choice`, the parameter controlling tool calls, at its default `auto`, and say in the prompt when to use the tool. Claude Opus 5.6 might still answer without calling it, so look for a `tool_use` block, the content block that carries a tool call. In Python:

```python
import anthropic

client = anthropic.Anthropic()
tool = {
    "name": "value_car",
    "description": "Estimates a used car's price. Use it for price questions.",
    "input_schema": {
        "type": "object",
        "properties": {"car": {"type": "string"}},
        "required": ["car"],
    },
}
response = client.messages.create(
    model="claude-opus-5-6",
    max_tokens=1024,
    tools=[tool],
    messages=[{"role": "user", "content": "Use value_car to price my 2018 Honda Civic."}],
)
calls = [b for b in response.content if b.type == "tool_use"]
if not calls:
    print("No tool call was made")
```